**Project ID or project number for Google Cloud Secret Manager?**

When a self-hosted Claude Managed Agents server is pointed at Google Cloud Secret Manager, the project is identified by its ID, such as `my-project`, and not by its number. The server writes the secret of each new vault credential under a prefix that you reserve, for example `cma-server-prod--`. These values go in the settings file as `project` and `prefix`, in a `secret_store` block with `type: gcp_secret_manager`:

```yaml
secret_store:
  type: gcp_secret_manager
  project: my-project
  prefix: cma-server-prod--
```